The Claude for Small Business plugin is a plugin that a small business installs and then adapts to itself. After installation, the user can look at what the plugin contains and customize it, so that it ends up tailored to that particular business. Claude Academy explains the process in "How to install and use the Claude for Small Business plugin".